**Why does my Managed Agents advisor's advice show up as `[{"type": "redacted"}]`?**

*I gave my agent an advisor, but the advice event has no text in it. Did I misconfigure something?*

Nothing is broken. In Claude Managed Agents (beta), an advisor is a model that the session's primary thread consults mid-turn, and whether your client can read its advice is that advisor model's policy. The behavior mirrors the result variants of the advisor tool on the Messages API. A model that returns plaintext there delivers readable text content in Managed Agents. A model that returns redacted results, such as Claude Opus 5.6, delivers `[{"type": "redacted"}]` as the message content on every client surface. Your agent isn't missing out: it still reads the full advice server-side.